"Nobody wants to drive an hour and go home after one match," says the secretary of an amateur football league who is planning a summer cup. She would like the clubs to play in small groups first, with standings, and only then move on to elimination rounds. She wonders whether a bracket tool can lay out more than straight elimination.

The Tournament Bracket Maker plugin for Claude offers two formats. One is a knockout bracket, the elimination draw on its own. The other places a group stage with tables before the knockout. The plugin's listing in the Claude marketplace words the choice as "a knockout, or a group stage with tables before it". The secretary's plan matches the second format. She gives Claude the clubs and gets a printable bracket in which the group stage and its tables come ahead of the knockout.